A customer starts a mortgage application on mobile, then carries on with a branch representative while Claude holds the full context and uses Textract to prepare documentation. Anthropic's financial services guide to building autonomous AI agents gives this scenario to show one Claude agent, deployed through Bedrock's unified API, working across channels. Voice runs through Amazon Lex, mobile through Amazon Pinpoint, and AWS AppSync handles real-time synchronization. The capability is called omnichannel support.